An electric-vehicle charging network added a "restart this charger" button and a searchable FAQ to its app. Its Claude-based ticket router sees only the drivers who still write in, so the router's accuracy reports say nothing about problems that were solved earlier.

The self-service deflection rate covers that earlier stage. It is the percentage of potential tickets resolved through self-service options before they enter the routing system. A higher rate indicates effective pre-routing triage, meaning the sorting that happens before a ticket reaches the router.

The developer counts issues settled by the button or the FAQ as a share of all potential tickets. The target is 20–30 percent, and top performers achieve 40 percent or higher. For every 500 potential tickets, hitting the target means 100 to 150 never reach Claude for routing. This metric is useful whether or not an LLM routes the remaining tickets.